**Q: I keep hearing about Claude Ship for GitHub pull requests. Which plan do we need to get it?**

Claude Ship is for organizations on the Team and Enterprise plans. It is a set of three agents that help get GitHub pull requests ready to merge: Code Review looks for issues such as logic errors and security vulnerabilities, PR Steward works on review feedback and failing checks, and Claude Approvals checks pull requests against an approval policy that you write.

Being on Team or Enterprise isn't enough in every case. The agents aren't available to organizations with Zero Data Retention enabled, the HIPAA configuration applied, or customer-managed encryption keys. If you qualify, someone with the Owner role or the Claude Ship Admin permission sets it up in **Organization settings > Claude Ship**.